If an existing OpenTelemetry destination should receive Claude API spans from a different set of workspaces, you can update its coverage in the Claude Console. The condition to watch is the **Workspace** filter on the OpenTelemetry settings page, which should read **All** when you click the destination. Once the destination is open, make the edit in its **Workspaces** section and confirm it with **Save**.